**I just changed my webhook URL and Zoom posted something odd to my server with a "plainToken" in it. What is that?**

That is Zoom's CRC (Challenge-Response Check) validation request. According to the webhook server example in the Zoom plugin (Anthropic's knowledge-work-plugins repository), Zoom sends this request when a webhook URL is added or changed, and your server must respond within 3 seconds. It arrives as a POST whose JSON body has `event` set to `"endpoint.url_validation"`, a `plainToken` inside `payload`, and an `event_ts` timestamp. The example shows this sample request:

```json
{
  "event": "endpoint.url_validation",
  "payload": {
    "plainToken": "qgg8vlvZRS6UYooatFL8Aw"
  },
  "event_ts": 1654503849680
}
```